"Validate and hand off" is the fourth and last step of the access-policies command in the claude-for-msft-365-install plugin, the admin tooling for the Claude Office add-in. By then the admin has an `access_policies` array, a JSON list of allow/deny statements that decide which add-in features are available. The command tells Claude to read that finished array back to the admin as a table with four columns (effect, action, resource and identifiers) before generating anything. Claude then passes the array to the plugin's manifest command as the `access_policies` key.